# Briefing: oncall-kit and its fictional incident threads

**What the repository is.** The On-Call Kit, published by Anthropic as the oncall-kit GitHub repository under the Apache-2.0 license, puts Claude in a team's incident channel. According to its README, Claude investigates when an alert fires and posts a first-pass diagnosis with a link behind every claim; a human decides what to do, and Claude then watches the fix land and records what was learned. The README marks the kit as a reference implementation that is not maintained and does not accept contributions.

**How it is built.** The kit consists of playbooks, templates and a guided setup that drafts playbooks from a team's own incident history. Its skills are markdown instruction files that each tell Claude how to do one job. They name capabilities such as the metrics source or the log store instead of vendors, and a generated file, `STACK.md`, maps each capability to the tool a channel has connected.

**The test fixtures.** Alongside this material, the repository ships invented incident threads under `test-fixtures/corpus/threads/`. `INC-2003.md` is one such file, and its title carries the label "FICTIONAL — test fixture". Nothing in it reports a real incident.

**What INC-2003 depicts.** In the made-up thread, dated 2026-05-12, a responder named Dan Kovac picks up a `ci-flaky-test` alert. He scopes failures by pipeline, checks recent releases and merges, reads a full failure log, and traces the problem to one test flaking on spot runners under resource contention. After a temporary skip with an expiry is put in place and the issue goes to its owner, metrics return to baseline and he closes the incident.